At a design agency, staff ask for a higher Claude usage credit allowance when a big project lands. Ngozi, the operations lead, wants a weekly summary of who was granted more and how much, without chasing the admins who said yes.

The Claude Compliance API logs each approval as `extra_usage_spend_limit_increase_request_approved`. She can filter the activity feed to that type:

```
GET /v1/compliance/activities?activity_types[]=extra_usage_spend_limit_increase_request_approved
```

Four fields supply her summary. `requester_user_id` is the tagged ID of the member who asked, such as "user_01HX...". `amount` is the approved spend limit in minor units, for example cents. `spend_limit_id` identifies the member's spend limit that the approval created or updated, and `spend_limit_increase_request_id` identifies the approved request. All four are optional and may be null, so blank cells are possible.